Every month, Amara, who plans purchasing for a chain of garden centers, receives summaries of what sold. The reports look backward, and her real question concerns next season: how much stock will be needed? She asks her data team whether the agents they run could go further than totals and averages.

Her team finds a relevant statement in the Google Cloud BigQuery listing in the Claude marketplace. It invites users to "move past standard analytics and utilize BigQuery's advanced features, such as forecasting, to generate higher-value intelligence." Forecasting is the one advanced feature that the listing names as an example, and it is described as a feature of BigQuery itself. The route is to connect agents with BigQuery through this connector, which is added from claude.com/marketplace/plugins/bigquery-connector. That the outcome is "higher-value intelligence" is the listing's wording, and Amara's team reads it as the listing's claim.